**Visit windows in the NIH/FDA clinical trial protocol template**

The NIH/FDA clinical trial protocol template, an asset of the clinical-trial-protocol skill in Anthropic's healthcare GitHub repository, says allowable windows should be stated for all visits in the Schedule of Activities (Section 1.3). A window is the permitted variation in a visit's timing. Writers should weigh feasibility and the relevance of the visit time points to study endpoints. Pharmacokinetic (PK) studies may allow little or no variation, with required time points measured in minutes or hours, whereas a 6-month follow-up visit might have a window of several weeks.